**Q: My company's managed settings require the sandbox, and I want Claude to use the iOS Simulator pane in the desktop app. Can I enable that myself?**

Not from your own settings files. The Claude Code setting for this is `allowMobileSimulatorToolsOutsideSandbox`, which lets Claude use the desktop iOS Simulator pane where managed settings require the sandbox.

Its scope is `Managed`, so it goes only in the settings your organization deploys. It doesn't belong in `~/.claude/settings.json`, `.claude/settings.json`, or `.claude/settings.local.json`. Ask the administrator who maintains your organization's managed Claude Code settings to add `allowMobileSimulatorToolsOutsideSandbox` there.